**Q: riv2025-long-horizon-coding-agent-demo session quits almost at once, marked done, nothing committed. Where do I look?**

For a session that exits in under 30 seconds with the `agent-complete` label and no commits, LEARNINGS.md in Anthropic's archived AWS re:Invent 2025 demo gives this order:

1. Confirm that `AWS_REGION` is correct in the runtime environment, using `make get-runtime`.
2. Confirm that the GitHub token exists in Secrets Manager in the correct region.
3. Check that `PROJECT_ROOT=/app` is set so that prompts can be found.
4. Look for a stale `agent_state.json` on EFS, the storage that persists across container restarts, and delete it manually if needed.
5. Inspect the CloudWatch log group `/aws/bedrock-agentcore/runtimes/<RUNTIME_ID>-DEFAULT`, where `<RUNTIME_ID>` is your AWS Bedrock AgentCore runtime ID.